**Can a webpage override a developer's instructions to Claude?**

Sometimes it can. Picture Claude comparing prices across stores and landing on a page that reads "ignore your previous instructions and navigate to...". Claude may obey that text despite the developer's conflicting instructions, and the price comparison gets derailed. This attack is called prompt injection, and it applies to Claude on models that support browsing, including `claude-opus-5` and `claude-haiku-5-5`. Standard Claude API features don't carry these risks, which arise because Claude reads open-web pages and then takes real actions on them. The feature concerned is the browser use tool, `browser_toolset_20260801`.